Fixes for some issues in earlier text editor tool versions, plus a way to set the truncation length when viewing large files, shipped together on July 28, 2025. The truncation setting was a new parameter, `max_characters`, and supplying it was optional. Developers on the Claude Platform got both improvements in the tool version named `text_editor_20250728`.